`print_download_summary` comes from the Claude Cookbook's `file_utils` module and prints a summary of the download results from a Claude Skills request. The Python notebook "Claude Skills for financial applications" (October 15, 2025) calls it with `excel_results`, the results returned after the Excel Skill generated a dashboard. A condition follows that requires at least one result and a true `"success"` value on the first result before any success message appears.

```python
from file_utils import print_download_summary

print_download_summary(excel_results)
if len(excel_results) > 0 and excel_results[0]["success"]:
    print("\n✅ Financial dashboard Excel created successfully!")
```